**Tidying a dataset folder and running an analysis script**

A user asks a Claude-powered app to reorganize a folder of data files, install a missing package and run an analysis script over the result. Each step is ordinary shell work: file management, environment setup and data processing. Builds, test runs and scripted automation are the same sort of task. On the Claude API, the feature suited to all of them is the bash tool, `bash_20250124`, where Claude names each command and the app executes it in its own session.